# Worked example: letting an agent fetch a site and its subdomains

An agent on Claude Managed Agents (beta) must read `example.com` and all of its subdomains with the `web_fetch` tool. It runs in a cloud environment with `limited` networking.

The tool's own allowlist comes first. `allowed_domains` should be set on both `web_fetch` and `web_search` in any type of environment. On `web_fetch` it serves security, because each fetched URL can carry data to its destination. One entry, `example.com`, is enough here, since `allowed_domains` matches a domain and every subdomain.

A `limited` environment applies its `allowed_hosts` list to the web tools as well, and that list matches more strictly:

| `allowed_hosts` | `example.com` | `www.example.com` |
| --- | --- | --- |
| `example.com` | Matched | Not matched |
| `*.example.com` | Not matched | Matched |
| Both entries | Matched | Matched |

The second row fails quietly. With `example.com` on the tool and only the wildcard on the environment, the session is created, because the creation check counts the domain as within `*.example.com`. The tool nevertheless returns nothing from `example.com` itself. The working environment, in Python, lists both forms:

```python
environment = client.beta.environments.create(
    name="support-agent",
    config={
        "type": "cloud",
        "networking": {
            "type": "limited",
            "allowed_hosts": ["example.com", "*.example.com"],
        },
    },
)
```

These hosts are now open to code in the sandbox too, so an agent that needs less than the whole site should get exact hosts instead. Were `allowed_hosts` empty, neither web tool would return a page or result. A tool lacking its own list would return content only from `allowed_hosts`. In an `unrestricted` environment or a self-hosted sandbox, the environment places no limit on the web tools.